**Calls the self-hosted Agent Proxy makes for itself**

Claude Code's self-hosted Agent Proxy calls the Anthropic API on its own behalf for four tasks:

* Getting short-lived tokens with its key
* Redeeming runners' and sessions' credentials for Anthropic tokens
* Sending a heartbeat about every 30 seconds, with details such as a random ID and its version
* Fetching the certificate authority (CA) certificate for the GitHub relay

While running, the proxy sends no telemetry, and it calls no other Anthropic address for itself.